**Q: Beginner here. If I bundle 200 support-ticket summaries into one Claude batch, do I get a single giant response back? And how do I read it from Python?**

You get 200 results. Batch processing on Claude Platform takes many Messages API requests, runs them asynchronously, and returns one result for each request. Once the batch has ended, loop over its results with the Anthropic Python SDK:

```python
client = anthropic.Anthropic()
batch_id = os.environ["MESSAGE_BATCH_ID"]

for entry in client.messages.batches.results(batch_id):
    print(entry.custom_id, entry.result.type)
```

Each `entry` is one request's outcome, labeled with its `custom_id`. Keep in mind that a request declined by a safety classifier also shows the type `succeeded`, so check `entry.result.message.stop_reason` for `refusal` on succeeded results.